Developers who want to own the agentic loop around Claude's browser use tool don't have to use the tool runner, the SDK helper that can run that loop for them. The beta browser toolset in the Python and TypeScript SDKs also works inside a hand-written loop: send requests with `client.beta.messages.create`, include the toolset in `tools`, and reply to the browser action calls that come back. The reply is produced by the toolset's own method, named `toolResult` in TypeScript and `tool_result` in Python.

```typescript
// browser: the toolset instance; call: a tool_use block from the response
const result = await browser.toolResult(call);
```